**Is there a resource I can archive that takes all live sessions down with it?**

I'd expect removing a parent object to cascade, as it does in most systems I've used.

**Answer:** None of the obvious candidates does that. In Claude Managed Agents (beta), running sessions continue after each of these actions:

- Archiving the agent
- Pausing its deployment
- Archiving its deployment
- Archiving or deleting a vault
- Archiving or deleting a credential

Those operations have other effects. The deployment actions control scheduled runs, and the vault and credential actions remove a secret from running sessions after a possible delay. To halt work in flight, interrupt the running sessions separately by sending the `user.interrupt` event.